An engineer at a recruiting firm wants a screen with one pane per team member: the lead agent on the left, and the helper agents that draft job ads and research salaries on the right, each filling with text as it is written. So far only the left pane moves, and the others jump from empty to finished.

Per-thread delta streaming in the Claude Managed Agents API solves this. Every session thread has a stream of its own, and that stream takes the same `event_deltas` parameter as the session-level stream. With `event_deltas` on a subagent's thread stream, its text previews there in real time, rather than appearing only once its whole turn is buffered. He can feed each thread's stream into its own pane.

The feature is in beta under the header `managed-agents-2026-04-01`, and the Anthropic Python SDK needs version 0.118.0 or later for it.